`Request too large (max 32MB; 20.1MB of about 33.4MB is images or documents).` is one of Claude Code's measured size errors, shown when a request sent straight to the Claude API was rejected by the API. It means images or documents pushed the request past the 32MB limit on the raw request body. Claude Code then retries the request with those images and documents stripped out.